Lena writes the small service that receives Anthropic event notifications. To check incoming signatures she needs the shared secret, so she searches the Terraform state and outputs for it and finds nothing.

She won't find it there. On the `anthropic_beta_organization_webhook` resource of the Anthropic Terraform provider, the signing secret isn't exposed as an attribute, which means Terraform never stores it. The way to obtain a usable secret is to regenerate it through the API once the endpoint exists:

```
POST /v1/organizations/webhooks/{webhook_endpoint_id}/regenerate_signing_secret
```

In place of `{webhook_endpoint_id}`, Lena puts the resource's `id` attribute. The call returns the secret's value, and she has to store it herself, because Terraform keeps no copy of it.